**I've implemented plenty of JSON-RPC. Why did SEP-2322 add a separate method for answering a task's input requests? Couldn't the client simply reply on the same id?**

It couldn't, because of who is making the request. In the persistent (Task-based) workflow of MCP proposal SEP-2322 (Multi Round-Trip Requests, created 2026-02-03), the client sends `tasks/result` and the server answers with an `InputRequests` object. Those two messages are a request and its response, and they share one JSON-RPC `id`.

When the client then sends its `InputResponses` object, that message is a fresh client request with a new JSON-RPC `id`, and it therefore needs a method name of its own. SEP-2322 proposed `tasks/input_response` for this. The SEP records the accepted design; later changes appear in the current MCP specification.